## `~/.claude.json` and the connection record

`~/.claude.json` holds Claude Code's record of where the organization's Enterprise Admin Console connection sent requests. It has the organization's ID and no credentials. For a cloud provider, it adds the provider with its region, project, resource, base URL host, AWS profile, and Amazon Bedrock inference profiles, which can include an AWS account ID. For a gateway, it adds the gateway's host. It holds the identity provider's address for identity-provider sign-in to a gateway or Amazon Bedrock proxy, and for in-app Workforce Identity sign-in. With in-app Entra ID sign-in, it holds Microsoft's sign-in address with the tenant ID.